# Intellectual property work in the `ip-legal` plugin

The `ip-legal` plugin in Anthropic's Claude for Legal repository covers intellectual property through a set of named agents. They can be grouped by purpose: screening, enforcement, licenses and contracts, and portfolio upkeep.

Screening begins with the Trademark Clearance Screener (`/ip-legal:clearance`), which performs first-pass clearance using a knockout check and confusion heuristics. For patents, the FTO Triager (`/ip-legal:fto-triage`; FTO stands for freedom to operate) takes a structured first look at potentially blocking patents, and its result is triage, not an opinion. The Infringement Triager (`/ip-legal:infringement-triage`) spans trademark, copyright, patent and trade secret, and it supplies factors, not a finding.

Two agents handle enforcement correspondence. The Cease & Desist Drafter (`/ip-legal:cease-desist`) either drafts or triages a cease-and-desist letter, calibrated to the user's enforcement posture. DMCA Takedown (`/ip-legal:takedown`) has three jobs: drafting a takedown, triaging one that was received, and drafting a §512(g) counter-notice.

Licenses and contract language have their own pair. The OSS Compliance Checker (`/ip-legal:oss-review`) classifies open source licenses against the user's deployment model. The IP Clause Reviewer (`/ip-legal:ip-clause-review`) examines assignment, ownership, license grants, warranties and indemnities.

Portfolio upkeep is split between a command and a schedule. The IP Portfolio Tracker (`/ip-legal:portfolio`) covers registrations, renewals, maintenance fees and use declarations, while the IP Renewal Watcher is a scheduled agent that produces a deadline report from the IP portfolio register. Whatever any of these agents produces is a draft for attorney review and is not a legal conclusion.